An application sends Claude a question with instructions for getting extra data, Claude asks for the data it needs, the server fetches that data, and the application returns it so that Claude can write a complete answer. These four moves alternate between the application and Claude. They are named, in order, initial request, tool request, data retrieval, and final response, and together they form the flow of Claude's tool use.